**Moving Claude Design projects: HIPAA-ready organizations compared with ZDR organizations**

On December 1, 2026, Anthropic's claude.com changelog announced that Claude Design now lives inside Claude as an artifact type on every plan. Projects from the standalone site, claude.ai/design, can be brought over with an option called Move to Claude. Two kinds of organization have a condition to meet first: those with the HIPAA-ready configuration, and those with zero data retention (ZDR) for Claude Code.

| | HIPAA-ready configuration | ZDR for Claude Code |
|---|---|---|
| Who acts first | An Owner | An Owner |
| What the Owner turns on | Artifacts and Design | Artifacts |
| Coverage limit | Moved projects and design systems aren't covered under the business associate agreement (BAA) | ZDR doesn't cover artifacts |

In a HIPAA-ready organization, both settings have to be on before projects can move. Turning them on doesn't extend the BAA to moved projects or design systems, so Anthropic says to keep protected health information (PHI) out of them.

An organization with ZDR for Claude Code has one setting to change, which is artifacts. Once an Owner turns it on, projects can move. The organization's ZDR arrangement doesn't extend to artifacts, and artifacts are the form that Claude Design now takes inside Claude.

These limits are worth reading before anyone chooses Move to Claude, because a move can't be undone. The original project becomes read-only once it has moved.